**`defaultShell` and skill `shell` in Claude Code**

`defaultShell` in `settings.json` and `shell` in skill frontmatter each direct a type of command to PowerShell. The first routes interactive `!` commands:

```json
{"defaultShell": "powershell"}
```

The second runs a skill's `` !`command` `` blocks in PowerShell:

```yaml
shell: powershell
```

A skill is a reusable prompt-based workflow. Both settings work only when the PowerShell tool, a preview feature that runs PowerShell commands natively, is enabled.